While building a help bot for a home thermostat, a Go developer fills in an `anthropic.SearchResultBlockParam` with a passage from the manual. She has used `anthropic.NewTextBlock` for plain text, but she can't see how this struct becomes a block in her message.

A `search_result` block passes a developer's own retrieved text to the Claude API. In the Anthropic Go SDK, it can be built as a union struct literal. The union type, `anthropic.ContentBlockParamUnion`, represents a content block, and its `OfSearchResult` field selects the search result variant. That field takes a pointer, so the struct needs a leading `&`:

```go
block := anthropic.ContentBlockParamUnion{OfSearchResult: &anthropic.SearchResultBlockParam{
    Source:    "https://docs.example.com/thermostat/reset",
    Title:     "Factory reset",
    Content:   []anthropic.TextBlockParam{{Text: "Hold the dial for ten seconds."}},
    Citations: anthropic.CitationsConfigParam{Enabled: anthropic.Bool(true)},
}}
```

The resulting `block` is passed to `anthropic.NewUserMessage` beside her question, which stays an ordinary text block.